**Q: One employee exists in both our Okta and Entra directories, and both sync to Claude. I removed her from Okta, so why does she still have her role?**

The Entra directory probably still grants it. Claude centralized management identifies a person by email address, so the same address in two directories (the users and groups each identity provider syncs through SCIM) is one person. She gets the highest matching role in the mappings table, whichever directory grants it, and removing her from one directory doesn't remove a role that the other still grants. Check her groups in the remaining directory. This applies to the multiple identity providers beta for parent organizations enrolled in centralized management, on Enterprise plans and Claude Platform.